**What do quality and purchasing each get out of one run of the supplier escape chain in Claude for Manufacturing?**

A run of `supplier-escape-to-alternate-source` yields two separate artifacts for two audiences, not one page with two sections. Quality takes the corrective action record: the nonconformance report (NCR), the containment plan and the 8D. Supply Chain takes the supplier signal and the sourcing package, meaning the request for quotation (RFQ), the missing-items list, and the candidate suppliers with any single-source risk flagged. The run also produces a cover email per supplier and, where parts reached a customer, a draft of the escape notification.